libssl1.1 is the package that the Zoom plugin's `meeting-sdk/linux` skill says to install when a bot built on the Zoom Meeting SDK for Linux segfaults during authentication. In the skill's table of common issues, the entry "Segfault on auth" has an OpenSSL version mismatch as its cause, and installing libssl1.1 is the listed solution.